**I always thought a Claude Docs link needed a Claude login. If I turn on "Anyone with the link," what does someone without an account actually get?**

It depends on when the doc was made. Most docs created after 4 PM PT on December 14, 2026 and shared with "Anyone with the link" open without sign-in or a Claude account. Older docs do require signing in. Either way, the link gives view access only. A reader who isn't signed in also gets a reduced view: comments, charts, diagrams, and some other parts of the doc won't appear. Keep that in mind if your doc depends on a chart to make its point.